**After uploading through the Files API, my agent still can't see the file. Isn't uploading enough in Claude Managed Agents?**

Uploading is only half of the job. The file also has to be mounted in the session's sandbox, which you do by adding it to the `resources` array when the session is created. In Python, with `file` being the object your upload returned:

```python
session = client.beta.sessions.create(
    agent=agent.id,
    environment_id=environment.id,
    resources=[
        {
            "type": "file",
            "file_id": file.id,
            "mount_path": "/data.csv",
        },
    ],
)
```

The entry declares its `type` as `"file"`, names the upload by `file_id`, and optionally sets a `mount_path`. C# and Go spell the array `Resources`. Claude Managed Agents is in beta under the `managed-agents-2026-04-01` header, and Amazon Bedrock sessions get files without the Files API.